Samir has signed in three times in a row on his Windows laptop, and his coding tool still answers `401 Invalid authentication credentials`. He pays for a subscription and can't see why a new sign-in changes nothing.

Running `/status` in Claude Code shows an `API key` row that isn't marked as not in use. That means an approved `ANTHROPIC_API_KEY` is the active credential. It takes precedence over his login, so `/login` doesn't replace it.

Samir can rotate the key in the Claude Console if he wants to keep using a key. To fall back to his subscription, he removes the variable in PowerShell:

```powershell
Remove-Item Env:ANTHROPIC_API_KEY
```

In a shell such as bash, the equivalent command is:

```bash
unset ANTHROPIC_API_KEY
```